A parser for Claude Enterprise session metadata from users' machines should allow `null` in two places: `workspace_id` and the `email_address` inside `user`. The remaining fields are `id`, `organization_uuid`, `user.id`, `product_surface`, `created_at`, `updated_at`, and the `tags` object.

```json
{
  "type": "compliance_local_session",
  "id": "clls_01HxKpLmNoPqRsTuVwXyZaBc",
  "organization_uuid": "9a1e0000-0000-0000-0000-000000000000",
  "workspace_id": "wrkspc_01SvYKoWVRVHoEbwESNvzYdR",
  "user": {
    "id": "user_01GpKpLmNoPqRsTuVwXyZaBc",
    "email_address": "engineer@example.com"
  },
  "product_surface": "cowork",
  "created_at": "2026-07-09T14:02:11Z",
  "updated_at": "2026-07-09T14:02:38Z",
  "tags": {
    "cost_code": "CC-4410"
  }
}
```

Objects of this shape fill the `data` array, next to a `next_page` token, in the Compliance API's local session list response, and their `type` is `compliance_local_session`.